**Q: Which controls does League rely on to use Claude in healthcare?**

League CEO Dan Galperin said security is the first question on everything the company does, and that Anthropic clearly treats it the same way. He said the controls let League tier model access, manage which connectors are available and to whom, and set the boundaries it needs.

Galperin offered further assessments of his own. He called Claude Security excellent and described the spend and usage transparency as "the best we have seen in this market." The point he ranked as most important was that Anthropic already understands what it takes to operate in a regulated industry, which he said shows up in how it builds. League makes software for health plans and providers.